**Saw `model: :"claude-opus-5-6"` in a pull request. Typo? That colon before the quote looks wrong to me.**

It's valid. `:"claude-opus-5-6"` is a Ruby Symbol, written with quotes because the name contains hyphens. The Ruby SDK's `client.beta.agents.create`, which defines an agent for Claude Managed Agents, accepts the model in that form:

```ruby
agent = client.beta.agents.create(
  name: "GitHub Assistant",
  model: :"claude-opus-5-6",
  mcp_servers: [{type: "url", name: "github", url: "https://api.githubcopilot.com/mcp/"}],
  tools: [{type: "mcp_toolset", mcp_server_name: "github"}]
)
```

Here `model:` sits beside the other keyword arguments, `name:`, `mcp_servers:` and `tools:`. The model is configured on the agent object, and sessions then refer to that agent by its ID. While reviewing, check that this beta `create` call runs in setup code and not in the request path, since agents are persistent.